One line is enough to tell Claude Code both what finished looks like and to begin working. The condition that you type doubles as Claude's directive, and a turn starts right away with no follow-up prompt from you. Elapsed time then appears on the `◎ /goal active` indicator for as long as the goal lasts. That line is the `/goal` command plus your condition, for example:

```text
/goal all tests in test/auth pass and the lint step is clean
```